A freelance copywriter has installed Anthropic's Marketing plugin from the anthropics/knowledge-work-plugins repository and wants to know how to start a review of a client's search performance without memorizing syntax. The plugin's `/seo-audit` skill can be started in two ways. He can type the command, whose argument hint is `<url or topic> [audit type]`: a site address or a topic, optionally followed by the kind of audit.

```
/seo-audit <url or topic> [audit type]
```

He can also ask in plain words. The skill is triggered when a user asks for an SEO audit, keyword research, content gap analysis, a technical SEO check or a competitor SEO comparison. A request such as asking for a content gap analysis on the client's site therefore brings in the same skill as the slash command does.